Port IO is a plugin listed in the Claude marketplace, at claude.com/marketplace/plugins/port-io. It connects two things from Port directly to Claude: Port's context lake and Port's software catalog. The listing carries the tagline "Search your context lake and safely run actions," which names the two sides of the plugin: looking information up and running actions.